A regional sales manager had Claude build a pipeline chart in her weekly review doc two weeks ago, using data from her connected Salesforce app. Several deals have closed since, but the bars look exactly the same, and she is about to paste a fresh screenshot over them.

This is how Claude Docs currently behaves: charts and diagrams don't update automatically, even when the data comes from a connected app such as Salesforce or Google Sheets. The chart shows the numbers from when Claude last pulled them.

The fix is to ask Claude to pull the latest data from her connected apps, for example: "Pull the latest Salesforce numbers and refresh the pipeline chart." She needs to make that request each time she wants current figures, such as before every weekly meeting.